**Saved context that passes through someone else's hands**

Omar's MCP (Model Context Protocol) server handles warehouse stock adjustments. Before asking the user to confirm, it packs the warehouse and the approved quantity into a plain base64 string, then trusts those values when the client sends them back.

The string is `requestState`, part of Multi Round-Trip Requests in the MCP 2026-07-28 specification. It travels through the client, which could alter it, so a server receiving it MUST treat it as attacker-controlled input. When `requestState` influences authorization, resource access or business logic, the server MUST protect its integrity, for example with HMAC or AEAD, and MUST reject state that fails verification.

Integrity protection MAY be omitted only when tampering can cause nothing worse than request failure. Omar's state decides which stock changes, so the exception does not cover it. He adds an HMAC and rejects any retry whose state fails the check.